**What rules did domestic workers set for AI before the National Domestic Workers Alliance built Ask Aya?**

A national assembly of the National Domestic Workers Alliance (NDWA) ratified core principles for the project. Alistair Stephenson, NDWA's Chief Strategy and Impact Officer, summarized one of them this way: "AI must enhance and not degrade the quality of work." He added, "Human-centered care must be at the heart of everything." Three further requirements applied to the tool itself: it had to protect worker privacy, it had to stay opt-in, and it had to remain governed by workers. Ask Aya, the resulting support tool, is built on Claude.